`differential_niche_abundance` is the resolVI model method for niche abundance analysis, which examines how cell type neighborhoods differ. It appears in the spatial transcriptomics reference of the scvi-tools skill, in the Bio-Research plugin of anthropics/knowledge-work-plugins, where resolVI is the spatial model from `scvi.external`. The analysis requires a spatial neighbor graph, so squidpy (`sq`) builds one first with `coord_type="generic"`. The method then receives `groupby`, two groups and `neighbor_key="spatial_neighbors"`.

```python
sq.gr.spatial_neighbors(adata, coord_type="generic")

niche_results = model.differential_niche_abundance(
    groupby="resolvi_celltype",
    group1="T_cell",
    group2="Tumor",
    neighbor_key="spatial_neighbors"
)
```